**My MCP client drops back to `initialize` whenever its first request errors. That's the safe approach, right?**

That logic misclassifies some servers. Under Model Context Protocol (MCP) revision `2026-07-28`, a client working out a server's era has to look at which error came back, on both stdio and Streamable HTTP. A recognized modern JSON-RPC error, such as `UnsupportedProtocolVersionError`, identifies a modern server, meaning one that uses per-request metadata. In that case the client stays modern and retries with a version the server supports, without falling back. Anything other than a recognized modern error identifies a legacy server, one on `2025-11-25` or earlier that expects the `initialize` handshake, and only then is falling back the right move.